`mcp_server_url` is the field on a vault credential that ties it to a Model Context Protocol (MCP) server in Claude Managed Agents (beta). A vault is a collection of registered credentials, and credential types include `static_bearer` and `mcp_oauth`. Matching is done by URL: `mcp_server_url` must refer to the same server as the `url` declared in the agent's `mcp_servers` array. When no credential matches, the connection is attempted unauthenticated.